Vuetify MCP is the official hosted Model Context Protocol (MCP) server for the Vuetify ecosystem. It appears as a plugin on the Claude marketplace, where its tagline reads "Official Vuetify docs, APIs, and bins for AI agents." The listing includes an "Add to Claude" link, and it names Claude, Cursor, Grok and other MCP clients as clients that the server can serve.